The "Claude Fable 5.2 and Claude Mythos 5.2 migration guide" serves two migration targets on Claude Platform. A developer moving an application from a previous Claude version to Claude Mythos 5.2 uses it, and so does a developer moving to Claude Fable 5.2. The title begins with Fable, but Mythos is named in it as well, and this is the guide listed for that model.